# Troubleshooting: a memory store changed 20 minutes after the pause

**Symptom.** An agent on a self-hosted Claude Managed Agents server reports `status.type` `paused`, yet a memory store shows writes made well after that.

**Cause.** The token held by the session's worker can write to memory stores for up to an hour, even at `paused`. That window is far longer than the others around a pause. Git transfers through the server end within about 10 seconds, and the egress gateway can send credentials for 1 minute and keep connections for 2 minutes. Background processes have no such timer. They run until the session's container or pod ends, and if the worker runs outside a container or pod, they can keep going after the worker ends.

**Fix.** Do all the steps to stop the sandbox, then audit memory changes. Stopping the sandbox is also the remedy for background processes, and it ends Git transfers and gateway traffic sooner.

**Before you unpause.** Waiting for the windows to close isn't enough. A sandbox that is still running can regain Git and gateway access, so stop each one that you suspect. Consider the interrupted call as well: after the next message, it can run again in a sandbox with the same `/workspace`.

**If the call must not repeat.** Archive the session, in this order:

1. Follow all the sandbox stop steps.
2. Copy the files.
3. Archive.

Archiving is irreversible, and the stack's next check, which can come immediately, can remove `/workspace`. With the built-in roles, a session can be archived during an administrator's pause only by an administrator.